**Q: String ID or object? I keep seeing both in Claude Managed Agents rosters and can't tell if it's just style.**

The difference is which version of the stored agent gets used. A roster is the list of agents that a coordinator can delegate to (`subagents.predefined_agents`, beta), and it takes three forms for a stored agent, shown here in Python:

```python
"predefined_agents": [
    "agent_abc123",                                         # latest version
    {"type": "agent", "id": reviewer.id},                   # latest at save time
    {"type": "agent", "id": test_writer.id, "version": 4},  # exactly version 4
]
```

The bare string references the latest version. The object without `version` pins whichever version is latest when the coordinator is saved. The object with `version` pins that exact one, which fits a worker whose specific version you want to hold fixed.